`structured-outputs-2025-11-13` is the beta header that enabled structured outputs, the Claude API feature for guaranteed schema conformance, at its beta launch on November 14, 2025. The launch covered Claude Sonnet 4.5 and Claude Opus 4.1. On January 29, 2026, structured outputs came out of beta on the Claude API for Claude Sonnet 4.5, Claude Opus 4.5, and Claude Haiku 4.5, and requests for those models no longer required a beta header.